**Which side effects of getting EFS access are one-way doors?**

Three stand out for Enterprise Frontier Safeguards (EFS), in beta on Claude Models on Google Cloud (Anthropic managed), and the changes reach further than the workspaces you planned to use:

- **Compliance API:** it begins recording activity, and in a Claude Console organization that has EFS you can't turn it off yourself.
- **Access Transparency:** this record of Anthropic personnel access to covered data stays on once it's on. It starts per workspace, for example when you turn on EFS there.
- **Kept copies:** workspaces configured to retain data may keep copies of your API requests and responses. Changing workspace or organization settings later leaves existing copies in place.

Review all three before accepting the terms.